**The compaction request runs the prefix check too**

A compaction request, the Claude API call that asks for a summary of older messages (beta header `compact-2026-09-04`), is not exempt from the prefix check. That check, on models with preserved thinking such as `claude-haiku-5-5`, compares thinking blocks with the conversation that produced them, and it covers the blocks the compaction request carries. A changed `system`, changed `tools` or an edited message can therefore fail the compaction request itself. What happens then is determined by the `prefix_mismatch_behavior` setting.